**`AnthropicForbiddenException`, `Anthropic5xxException` and the C# hierarchy**

`AnthropicForbiddenException` signals an HTTP 403 from the Claude API in the Anthropic C# SDK. The remaining 4xx classes are `AnthropicBadRequestException` (400), `AnthropicUnauthorizedException` (401), `AnthropicNotFoundException` (404), `AnthropicUnprocessableEntityException` (422) and `AnthropicRateLimitException` (429). All of the 4xx classes also inherit from `Anthropic4xxException`. `Anthropic5xxException` signals any status of 500 or above, and `AnthropicIOException` signals a network failure. `AnthropicApiException` is the base class.